**Is listing the hostname enough when our certs aren't from a public issuer?**

The platform team signs our Git server's certificate with a certificate authority they run themselves. I've already added the host to the settings file of our self-hosted Claude Managed Agents server.

**Answer:** There's one more step. When a Git host uses a private certificate authority, the setup includes trusting that authority, on top of listing the host under `git.allowed_hostnames`. The order is: list the host and any branches agents can push to, handle the private-address setup if the hostname resolves to a private address, trust the private authority, and then apply the change. Hosts that don't use a private certificate authority skip the trust step.